The tax-filing analogy in Anthropic's January 22, 2026 article on Agent Skills compares today's general-purpose agents to a math genius working out a tax return from first principles, as opposed to an experienced tax professional who has filed thousands of returns. Like the genius, Anthropic says, agents are brilliant at reasoning through novel situations. However, they are often missing important context, can't easily absorb an organization's expertise, and don't automatically learn from repeated tasks.